**Worked example: growing from one MCP server to two**

A support bot written in Python reaches its ticket system through the MCP connector, a beta feature of the Messages API that lets Claude call tools on a remote MCP server. A one-server request needs only this much:

```python
client.beta.messages.create(
    model="claude-opus-5-6", max_tokens=1024,
    betas=["mcp-client-2025-11-20"],
    mcp_servers=[{"type": "url", "url": "https://example/sse", "name": "example-mcp"}],
    tools=[{"type": "mcp_toolset", "mcp_server_name": "example-mcp"}],
    messages=[...],
)
```

Now the team adds a wiki server that expects a token. Two parameters change together, because `mcp_servers` defines the connections and `tools` holds the `mcp_toolset` entries that point at them:

```python
mcp_servers=[
    {"type": "url", "url": "https://example/tickets", "name": "tickets"},
    {"type": "url", "url": "https://example/wiki", "name": "team_wiki",
     "authorization_token": wiki_token},
],
tools=[
    {"type": "mcp_toolset", "mcp_server_name": "tickets"},
    {"type": "mcp_toolset", "mcp_server_name": "team_wiki"},
],
```

Only the wiki entry carries `authorization_token`, which is an optional field. Each `mcp_server_name` repeats a `name` from `mcp_servers`, and each server has exactly one toolset pointing at it. Had the team added the wiki to `mcp_servers` alone, the API would have rejected the request as a validation error.

The name `team_wiki` was picked over "Team Wiki (prod)" on purpose. Short names made of ASCII letters, digits, hyphens and underscores are the safe choice, since anything else can bring a 400 on Claude Opus 5.6 and Claude Sonnet 5.6.

If the bot should use only a few of the wiki's tools, the toolset can run in allowlist mode. Setting `default_config` to `{"enabled": false}` turns the server's tools off by default, and `configs`, keyed by tool name, supplies overrides for individual tools. Both fields are optional.